Grouping by `model` and `service_tier` is the baseline for a realized-rate calculation, which divides Claude API cost by token count using Anthropic's Usage and Cost Analytics API. The grouping goes on both report reads:

```
GET /v1/organizations/analytics/cost
  group_by[]=model
  group_by[]=service_tier

GET /v1/organizations/analytics/usage
  group_by[]=model
  group_by[]=service_tier
```

Three more dimensions are conditional. Add `context_window`, `speed` and `inference_geo` to both reads wherever prices differ by them. The cost read additionally takes `token_type`, which ties each amount to a token count.